# Environments, sessions and sandboxes in Claude Managed Agents

Claude Managed Agents separates the description of a workspace from the workspace itself. An *environment* is the description: it holds the configuration of the sandbox in which an agent runs. The *sandbox* is what a session actually receives, a fresh Linux container isolated from those of other sessions.

A developer defines an environment one time and then cites its ID at the start of every session. Any number of sessions can point at that same ID. What they have in common is the configuration, because each of them is still given a separate container.

In the Python SDK, the link between the two is the `environment_id` argument, which takes the ID as a string. Here `client` is the SDK client, and `agent` and `environment` are objects created earlier:

```python
session = client.beta.sessions.create(
    agent=agent.id,
    environment_id=environment.id,
)
```

An environment whose config has `type: cloud` sets up cloud sandboxes. A team that wants the sandboxes on its own infrastructure uses self-hosted sandboxes in place of a cloud environment.

## Availability and data retention

Managed Agents is a beta feature with the beta header `managed-agents-2026-04-01`. The beta is offered on three platforms: the Claude API, Claude Platform on AWS, and Claude Models on Google Cloud (Anthropic managed).

A session is a stateful resource, and its transcript remains stored until you delete it. Managed Agents does not qualify for zero data retention (ZDR), with one exception: self-hosted Managed Agents under Legacy ZDR.